# Design note: what can sit outside your customer-managed key

A description of a Claude deployment that uses customer-managed encryption keys (CMEK) should not say that every record is under the customer's key. Anthropic may preserve specific records under Anthropic-managed encryption in three narrow cases.

**Legal requirement.** Anthropic may keep records where the law requires it to retain them. Material reported to NCMEC under 18 U.S.C. § 2258A is an example.

**Exigent risk of serious harm.** Examples are CBRNE weapons development, offensive cyberattacks, and imminent threats of violence.

**Contract violations.** This case covers violations of Section D.4 of Anthropic's Commercial Terms of Service, or of equivalent terms in a customer's other applicable agreement with Anthropic.

Preservation has controls around it. Outside of CSAM screening, it takes an explicit decision from a human reviewer, and it follows Anthropic's retention policy for commercial data. Each instance also produces a corresponding event in the Compliance API Activity Feed, carrying a reason code that conveys why the records were preserved.

Safety screening metadata also belongs in the description. These records are derived from Anthropic's automated safety scans and include items such as pattern identifiers and match indicators. They aren't conversation content. Anthropic retains this metadata under Anthropic-managed encryption, and it remains readable after you revoke your key.